**Q: What are the stages of a migration in the Claude Code Migration Kit?**

The kit runs a language migration with Claude Code in six steps:

1. Create the map and the rules.
2. Stress-test the rules.
3. Translate everything.
4. Compile.
5. Run it.
6. Match behavior.

Step 5 starts with hello world and moves on to smoke tests, which the kit describes as the cheap end-to-end proof before the expensive one. It has no dedicated kit artifact.

Step 6 either burns down the inherited test suite or builds a parity referee that compares against the old code. Your existing test suite is the artifact there, and `prompts/06-post-parity.md` is used after the gate.